**Why Claude Code skips the Bash file diff on `cifs` mounts**

On Linux and WSL, the file diff that Claude Code made for Bash commands could cause `git gc` or `mv` to fail on an SMB mount and lose files. For that reason, version 2.1.359 (January 5, 2027) stopped producing the diff on SMB (`cifs`) mounts on those two platforms. Anyone who still wants it on such a mount, knowing that risk, can set `bashEditDiffEnabled` to true.